`build-connector` is what the payroll-prep skill in Anthropic's small-business plugin tells Claude to offer when an owner wants the payroll flow to use a tool that isn't connected or listed. It checks the connector directory first and otherwise connects through Zapier. It never hand-builds against a raw API. Once the connection exists, the tool joins payroll-prep like any other optional connector and is subject to the same approval gates.